**Q: Our bounding boxes lined up perfectly on Claude Opus 4.6. On Claude Opus 5.6 they're off. The rescaling code assumes a 1,568-pixel long edge, which I thought was the limit.**

That limit is out of date, and it's a likely cause. Claude Opus 4.6, 4.5 and 4.1 cap images at 1,568 pixels on the long edge and 1,568 visual tokens. Claude Opus 5.6 supports high-resolution images automatically, with caps of 2,576 pixels on the long edge and 4,784 visual tokens.

Any code that rescales point or bounding-box coordinates has to work from the higher pair of numbers, because the lower ones can yield wrong coordinates. Replace the pixel constant with 2,576, and if your code also uses the visual-token limit, change that one to 4,784.